The Managed Agents quick start for the anthropics/commerce-agents merchant agent sends the headers `anthropic-version: 2023-06-01` and `anthropic-beta: managed-agents-2026-04-01`. It creates a `cloud` environment with limited networking that allows MCP servers and lists the MCP host in `allowed_hosts`:

```bash
H=(-H "content-type: application/json" -H "x-api-key: $ANTHROPIC_API_KEY"
   -H "anthropic-version: 2023-06-01" -H "anthropic-beta: managed-agents-2026-04-01")
curl -sS https://api.anthropic.com/v1/environments "${H[@]}" -d '{"name": "back-office",
  "config": {"type": "cloud", "networking": {"type": "limited", "allow_mcp_servers": true,
             "allowed_hosts": ["<YOUR_HOST>"]}}}'
```

`<YOUR_HOST>` is the host of the MCP server that the business runs.